`Anthropic`, the ordinary SDK client class, works with Claude in Amazon Bedrock when the credential is a bearer token. In Python, `base_url` takes `https://bedrock-mantle.{region}.api.aws/anthropic` with the AWS region filled in, and `api_key` takes the token. The Bedrock Mantle client isn't involved. SigV4 request signing is unavailable on this path; for that, the Python SDK requires `AnthropicBedrockMantle`.

```python
from anthropic import Anthropic

client = Anthropic(
    base_url="https://bedrock-mantle.us-east-1.api.aws/anthropic",
    api_key="YOUR_BEARER_TOKEN",
)
```